**MMRM, multiple imputation and LOCF compared in the clinical-trial-protocol skill**

Section 9.4.10 of a protocol drafted with Anthropic's clinical-trial-protocol skill (anthropics/healthcare repository) names a primary approach to missing data. The skill's Step 4 reference describes three candidates. The choice follows the endpoint and the design, and the protocol justifies it by the expected missingness patterns and the literature.

| | MMRM | Multiple imputation | LOCF |
|---|---|---|---|
| Full name | Mixed Model for Repeated Measures | MICE (chained equations) or similar | Last observation carried forward |
| Treatment of gaps | Includes all data without imputation | 20-50 imputations, combined via Rubin's rules | Carries the last value forward |
| Assumption | Missing at random (MAR) | Missing at random (MAR) | No change after dropout |
| Skill's guidance | For continuous endpoints with multiple timepoints | Offered as a primary approach | Generally not recommended unless it is the field standard |

MMRM and multiple imputation rest on the same MAR assumption and differ in mechanics, since the first imputes nothing and the second pools many imputations. LOCF is the only one of the three that the skill advises against.

Mixed models for repeated measures also appear in Section 9.4.9, in a different role. There they are a tool for longitudinal analysis of how endpoints move over time, alongside growth curve analyses. That section also holds exploratory endpoints, Pearson or Spearman correlations between biomarkers and efficacy with scatter plots, post-hoc subgroups clearly labeled as post-hoc, responder analyses, and dose-response analyses of efficacy and safety when there are multiple dose levels. Everything in 9.4.9 is hypothesis-generating for future studies. It is not powered, has no multiplicity adjustment and is interpreted cautiously given the risk of false positives.